To end up with the 10 most relevant chunks for a query, the Claude Cookbook's contextual retrieval guide, published September 13, 2024, first fetches 100. This over-retrieval casts a wide net with fast embedding search, after which a slower, more accurate model narrows the list. The technique is called reranking. In the guide's Python code, `db.search` gathers `k * 10` candidates, Cohere's `rerank-english-v3.0` keeps the top `k`, and a short pause limits the request rate. Here `documents` holds the candidates' text and `co` is a `cohere.Client`.

```python
semantic_results = db.search(query, k=k * 10)
rerank_response = co.rerank(
    model="rerank-english-v3.0", query=query, documents=documents, top_n=k
)
time.sleep(0.1)  # Rate limiting
```